**Writing a schedule for a Claude Code session task**

Days and months in a Claude Code session schedule can't be written as names like `MON` or `JAN`, and the extended characters `L`, `W` and `?` don't work either. What does work in any position is a wildcard (`*`), a single value (`5`), a step (`*/15`), a range (`1-5`) or a comma-separated list (`1,15,30`). The five positions are, in order, `minute hour day-of-month month day-of-week`. This standard cron format is what Claude passes to the `CronCreate` tool when it schedules a task.